# Troubleshooting: One Script Prompt Fits Some Topics and Not Others

**Symptom.** A social media tool built on the Claude API generates video scripts from user topics with a single generic prompt. The scripts suit some topics and miss the mark on others.

**Cause.** The topics need different kinds of content. "Programming" calls for an educational script with clear explanations and definitions, whereas "surfing" works better as an entertainment script built on excitement and visual appeal. A lone generic prompt can't handle both effectively.

**Fix.** Switch to a routing workflow, in which Claude first categorizes the topic and the category then selects a specialized prompt. One workable set of genres has six members. Entertainment is high-energy, culturally relevant and trendy in its language. Educational gives clear, engaging explanations with relatable examples. Comedy is sharp and unexpected, relying on clever observations and timing. Personal vlog is authentic and intimate, with conversational storytelling. Reviews are decisive and experience-based, and they highlight strengths and weaknesses. Storytelling is immersive, with vivid details and emotional connection.

Replace the generic prompt with one full script generation prompt per genre, each containing a "TOPIC" placeholder. The educational one might instruct Claude to "develop a clear, engaging script that transforms complex information into digestible insights using relatable examples and thought-provoking questions."

**After the fix.** Suppose a user enters "Python functions". The server asks Claude to categorize the topic, and in this example the assistant message reads "Educational". The server then sends Claude the educational prompt about Python functions to produce the actual script.